**Does a file-defined subagent see the Claude Code system prompt?**

No. When Claude delegates to a subagent defined in a file, the Claude Code system prompt isn't passed along to it. In its place the subagent gets its own system prompt plus some basic facts about the environment, such as which working directory it is in. That prompt comes from the subagent file's Markdown body, written beneath the YAML frontmatter.